**A stranger opened a pull request on my GitHub project. I assume I have to check out their branch before Claude Code's ultrareview can look at it, but I'd rather not trust their code. Is there a way around that?**

You don't need their branch on your machine. Ultrareview, Claude Code's research-preview cloud code review, clones the pull request in the cloud. Stay on a branch you trust and pass the PR number:

```bash
claude ultrareview <PR number> --trust-workspace
```

The branch you run from matters because `--trust-workspace` trusts your current folder for that run, which allows git and Claude Code to run programs named in its git configuration and project settings. PR-number reviews are for pull requests on `github.com`, and the flag needs Claude Code v2.1.309 or later.